**Environment key and dispatcher certificate lifetimes in self-hosted Claude Managed Agents**

An environment key in a self-hosted Claude Managed Agents deployment on Kubernetes is valid for 365 days. The dispatcher's certificate lasts longer, at 825 days. The dispatcher is the component, installed by the `cma-sandboxes` Helm chart in the namespace `cma`, that polls the server for work and gives each session its own sandbox pod. Both the key and the certificate have to be renewed before they expire, and each has its own renewal procedure.